The `usage` object reports token counts at two points in a streamed Claude Messages API response. It first appears inside the message in `message_start`, and again in the `message_delta` event near the end. An example `claude-opus-5` stream that calls a `get_weather` tool opens with `"usage":{"input_tokens":472,"output_tokens":2}` and later reports `"usage":{"output_tokens":89}`. In that stream, `input_tokens` is present only in the opening event, whereas `output_tokens` is present in both.